Sam, a wedding photographer using Claude Pro, wants to flag a clumsy email draft but worries that the report will carry his email address and be matched against everything else he has discussed with Claude. The thumbs up/down button on consumer Claude plans handles this differently. Anthropic de-links the feedback from the user ID, such as an email address, before Anthropic uses it. It also does not combine the feedback with the user's other conversations with Claude. What Sam does hand over is the related conversation itself: Anthropic stores that entire conversation, including any content, custom styles or conversation preferences, in its secured back-end for up to 5 years.